An Admin API key will not work for looking up the workspaces in which a federation rule is enabled. That lookup accepts one kind of credential: an OAuth access token scoped to `org:admin`. The operation with this requirement is List Federation Rule Workspaces, a beta endpoint of the Claude API reached at `GET /v1/organizations/federation_rules/{federation_rule_id}/workspaces`.